A data analyst has spent most of a working day cleaning survey files in one long back-and-forth with her coding assistant. She wonders whether the exchange will eventually get too long to continue and force her to start over.

Claude Code, Anthropic's terminal-based agentic coding tool, added automatic conversation compaction in version 0.2.47. Compaction condenses the conversation, and the changelog gave its purpose as "infinite conversation length". Since the feature was automatic, the analyst did not have to trigger it herself to keep working.

The behavior could also be switched on or off. To change it, she would open the configuration with this command and toggle the setting:

```
/config
```